**Q: If I put my agent inside a workflow, doesn't it stop being an agent and turn into a script?**

No, not as Anthropic describes it in its March 2026 article on common workflow patterns for AI agents. Workflows don't replace agent autonomy; they shape where and how agents apply it. A fully autonomous agent decides everything: which tools to use, what order to execute tasks in, and when to stop. A workflow instead establishes the overall flow, defines checkpoints, and sets boundaries for how agents operate at each step, while still allowing dynamic behavior within those boundaries. Every step can still draw on an agent's reasoning and tool use. The part that follows a defined path is the overall orchestration.